**Nextflow's Java requirement (nextflow-development skill)**

According to the installation guide of the nextflow-development skill in Anthropic's bio-research plugin, Nextflow requires Java 11 or later. After installing, the guide checks both Nextflow and Java:

```bash
nextflow -version
java -version  # Requires 11+
```

If the Java version is wrong, the guide's fix is to point the `JAVA_HOME` environment variable at Java 11, where the path below is a placeholder for the actual location:

```bash
export JAVA_HOME=/path/to/java11
```